`tags` is a read-only attribute of the `anthropic_beta_workspace` data source in the Anthropic Terraform provider, with the type Map of String. It contains the Workspace's user-defined tags as string key-value pairs, so both the key and the value of each entry are strings. One naming restriction applies: keys may not begin with `anthropic`.